Omar looks after a Model Context Protocol (MCP) server for a newsroom. Its editing prompt should travel with the house style guide, which the server already offers as a resource. He has modelled the prompt's messages on the type used for sampling and wonders whether that is the right one.

The type that fits is `PromptMessage`. In MCP specification version 2026-07-28, it describes a message returned as part of a prompt, and an array of them fills the `messages` field of the result of a `prompts/get` request. It has two required fields:

```ts
interface PromptMessage {
  role: Role;
  content: ContentBlock;
}
```

`PromptMessage` is similar to `SamplingMessage`, but it also supports embedding resources from the MCP server, which is what Omar needs for the style guide. Each message he returns must carry both a `role`, such as `"user"`, and a `ContentBlock` as its `content`.